Soil moisture readings from a farm sensor startup are exposed through an MCP server. The sprint board has a ticket titled "special token parser for AI agents," estimated at a week, and the developer assigned to it can't work out what the parser should do differently.

The ticket can be closed. With workload authorization grants for Claude Managed Agents (beta, available by request), Anthropic sends a short-lived JWT identifying the agent to the startup's OAuth authorization server. That server checks the grant's header and claims and, if everything passes, returns a bearer access token with its audience restricted to the requested `resource`.

The grant-specific work ends at the token endpoint. At the MCP server, the access token gets validated the same way as any other access token.